**Setup at quantity breaks and a visible margin**

When a job is priced at several quantities (quantity breaks), the setup cost has to be spread anew across each one, and the margin has to stand as a separate line instead of being hidden among the costs. Both rules belong to `quote-build`, the make-to-order quoting skill in the Claude for Manufacturing plugin. Setup is one of six cost elements the skill adds up, alongside tooling, outside processing, machine, labor and material.